**A teammate disabled the Compliance API during cleanup. What does that cost us in Enterprise Frontier Safeguards?**

*We're on Claude Platform and mostly read files, so he figured it was unused.*

Turn it back on. In Enterprise Frontier Safeguards (beta), on platforms that have the Safety Cases API, the Compliance API should remain on even when you use only files. The effects of having it off include these two:

- A workspace without a Case bucket (the bucket in your cloud account that receives readable Safety Cases and Transcripts) gets no Safety Cases while the Compliance API is off.
- On Claude Platform, any request sent during that time has no Transcript, either in your Case bucket or through the Safety Cases API.

Transcripts are part of what you investigate a Safety Case with.